A language-exchange app plans a two-week trial: switch on the new customer protections in its "schools" workspace, see whether records of Anthropic staff access appear across all five workspaces, then switch everything back.

Two parts of that plan misread Access Transparency, the Compliance API record of access to your data by Anthropic personnel. In the organization that carries traffic for Enterprise Frontier Safeguards (EFS) customers, Access Transparency turns on for one workspace at a time, and it turns on permanently. Turning on EFS in "schools" enables it there for good.

The other four workspaces get no records from that change. The one exception is an organization where Access Transparency is already on as a whole. This behavior applies on Claude Platform, Claude Platform on AWS, and Claude Models on Google Cloud (Anthropic managed), so the team should treat the step as one-way for that workspace.